**Why chat applications stream responses from the Claude API**

A chat application built on the Claude API usually has three parts: a client that the user types into, the application's own server, and Claude. Suppose a user asks, "What is quantum computing?" The client sends the question to the server, the server relays it to Claude, and Claude returns an assistant message.

In the standard arrangement, the server holds off until the entire reply has arrived and only then sends anything to the client. A response can take 10-30 seconds to generate, so for that whole stretch the user watches a loading spinner or three dots, with no sign that work is under way.

Response streaming changes how the reply is delivered. As soon as Claude receives a streaming request, it sends an initial response saying that it has the request and is beginning to generate text. A series of events follows, and each event is a small piece of the overall response. For the question above, successive events might carry "Quantum", then "computing", then "is". Although many events arrive, they all belong to one request to Claude.

The events come in several types, and the generated text travels in the type named ContentBlockDelta. Those are the events whose content belongs on the user's screen. The server can pass each text chunk along to the client the moment it arrives, and the user sees the answer grow word by word while Claude is still writing it, which makes the application feel much more responsive.